A graduate student, Kofi, is building a question-answering tool over his lab's equipment manuals. He has obtained a key from Voyage AI but cannot tell what name to give it so that the code will pick it up.

Kofi is working from "Retrieval augmented generation", a Claude Cookbook guide published July 2, 2024, in which Voyage AI generates the embeddings that the document search runs on. That guide expects the Voyage AI key in an environment variable called `VOYAGE_API_KEY`, set in Python like this:

```python
import os
os.environ["VOYAGE_API_KEY"] = "VOYAGE KEY HERE"
```

His real key goes where the placeholder text is. The name matters because the guide's in-memory `VectorDB` class calls `os.getenv("VOYAGE_API_KEY")` whenever it receives no `api_key` argument, then passes the value to `voyageai.Client(api_key=api_key)`. Calls to Claude use a separate Anthropic key, which the guide stores in `ANTHROPIC_API_KEY`.